**Fifty cases twice or twenty-five cases four times**

Running 50 cases twice and running 25 cases four times both produce 100 graded runs of a Claude app, and the approximate pass-rate noise of `1/sqrt(n·reps)` (`n` cases, `reps` repetitions each) comes to about ±10 points either way. An eval intended for iterative improvement, or hill-climbing, can therefore get its resolution from either direction. The two routes are fewer inputs with more repetitions per input, or fifty-plus inputs with a random held-out slice.